`ant auth status` is the confirmation step when you use CLI sign-in to send Messages API requests through an Enterprise Frontier Safeguards (EFS) workspace on Claude Platform. Two steps precede it: sign in under a CLI profile for that workspace, and then activate the profile.

```bash
ant profile activate <profile>
ant auth status
```

The check matters because a request sent through the wrong workspace can succeed without EFS.